A `system` prompt for a coordinator in Claude Managed Agents multiagent sessions (beta) should explain how to delegate to subagents. It covers four points: what to hand off and to whom, how many subagents to run at once, what the coordinator keeps, and what is too small to be worth delegating. A prompt string in Python that touches each point:

```python
system = (
    "Send changed paths and invariants to Concurrency reviewer, up to three at once. "
    "Send the module path and test command to Test writer. "
    "Keep design decisions and the final summary for yourself. "
    "Handle one-line edits directly instead of delegating them."
)
```